"AI Fluency for pK–12 educators" on Claude Academy has a listed length of about 3 hours and contains 1 quiz. Learners earn a completion badge at the end, in the final part, "Putting it all together," where they also plan their next steps. The course teaches the 4D Framework (Delegation, Description, Discernment and Diligence) to pK–12 educators and was created in partnership with Teach For America.